Late on a Friday, Wen, a build engineer at a game studio, receives a list of extra security checks from the backend team. Her job is to wire the list into the automated review that runs on pull requests, and she needs to know where it goes.

With the Claude Code Security Reviewer Action, the GitHub Action that has Claude analyze code changes for vulnerabilities, the setup takes two steps. First, Wen creates a text file containing the custom security categories, meaning named groups of vulnerabilities to check for. An example path is `.github/custom-security-categories.txt`. Second, she references that file in the workflow step, under `with:`:

```yaml
- uses: anthropics/claude-code-security-review@main
  with:
    custom-security-scan-instructions: .github/custom-security-categories.txt
```

The value of `custom-security-scan-instructions` is the path to her file, so the categories live in the text file and the workflow only points to it.